**Using a personal or service account key to change a Console IP allowlist**

In a Claude Console organization, a personal key or a service account key can overwrite the IP allowlist when two conditions hold: the key is not scoped to a workspace, and the account linked to it has the admin role. An Admin API key also works, as does an OAuth access token that carries the `org:admin` scope. These are the credentials that a Console organization can present to Replace IP Allowlist, the beta Claude API method at `POST /v1/organizations/ip_allowlist`.